The `AGENTS.md` file of the Zoom Plugin, in the anthropics/knowledge-work-plugins repository, gives different usage advice depending on the agent tool. For Claude Code, it says to install or load the directory as a plugin. For other agent ecosystems, it says to treat the `skills/` tree as the primary reusable asset.